Two services at a bike-rental company run on different models: damage reports use Claude Opus 4.7, and customer email triage uses Claude Opus 4.8. The developer wants both on one cheaper model and wonders whether the headline changes differ between them.

Claude Opus 5.6 costs less per token than either model, and three main changes apply to Messages API code from both:

* **Thinking is always on.** Omit `thinking` or set its type to `"adaptive"`; adaptive thinking runs either way.
* **A tool call can't be forced.** Use the `tool_choice` type `auto` (the default) or `none`, and ask for the call in the prompt.
* **The default effort is lower.** Effort is the level you lower when you want less thinking.

Other changes exist too, and each starting model has its own migration checklist, so the developer reads both. On the Claude API, `claude-opus-4-7` and `claude-opus-4-8` become `claude-opus-5-6`.